No Safety Case, no readable copy: when a Claude request never leads to a Safety Case (a record reviewed by the customer's team), the customer's bucket gets no readable copy of its prompts and responses. A business serving that customer shouldn't treat this as protection for the text it adds, since a bucket-holding customer who also sends requests might infer that text regardless. The readable copy in question is what Enterprise Frontier Safeguards (EFS) names a Transcript.